At the last budget review, Priyanka's numbers did not match the ones the Finance team brought. She is a cloud cost analyst, and half the meeting went to arguing over whose total was right, leaving little time to discuss why compute spending had risen.

The Snowflake connector in Claude Cowork addresses this mismatch. A connector lets Claude work directly with one of your systems, under permissions and access that you control. In the cloud cost anomaly workflow, where Claude reports which parts of a cloud bill jumped and why, the Snowflake connector lets Claude query the cost-and-usage tables in the warehouse. The anomaly report therefore runs against the same data Finance sees.

Priyanka adds the Snowflake connector during setup, before she runs the prompt that compares this month's AWS costs with the trailing three-month average.